A workspace's Amazon Resource Name (ARN) is what IAM (identity and access management) policies refer to on Claude Platform on AWS when they grant or deny access to that workspace. The request itself says which workspace it targets in the `anthropic-workspace-id` header. These policies have a gap to keep in mind: a Claude Console session covers the whole organization, and some Console pages bypass IAM checks.